**Where's the "re-grant access" option? Refresh failed on an already linked cloud account in Anthropic's Verification Portal with "Couldn't verify access", and all I can find is Link account.**

**Link account** is the one to use, even though the account is already linked.

1. On the **Linked accounts** page, click **Link account** and enter the same account. For a Google Cloud project, enter the project ID, not the number that the page lists.
2. Run the setup that the portal shows.
3. Click **I've granted access**, and then click **Verify**.

The account remains linked while you do this. If "Account limit reached" appears when you click **Next**, contact Anthropic support and say that the account is already linked.